Tobias, who maintains a weather dashboard, copied some sample code so that Claude would look up its capabilities only when needed. He logs an outgoing request and finds every one of his tool definitions in it. He did not copy anything wrongly. The Claude Cookbook recipe "Tool search with embeddings" (November 24, 2025) says in its text that Claude starts with only `tool_search`, the tool that finds other tools. Its Python sample code, however, passes the whole library plus the search tool on every request:

```python
tools=TOOL_LIBRARY + [TOOL_SEARCH_DEFINITION],
```

`TOOL_LIBRARY` is the full list of definitions, and `TOOL_SEARCH_DEFINITION` defines `tool_search`. The request uses `claude-sonnet-5-5` and the beta header `advanced-tool-use-2025-11-20`. In the recipe's printed Tokyo example, the first turn is a direct `get_weather` call with no search. Tobias should read the `tools` argument to know what is actually sent.